# How to check which skills and commands a Claude Agent SDK session loaded (Python)

Skills in the Claude Agent SDK are `SKILL.md` files discovered on disk, so it helps to confirm that discovery worked before Claude starts on a task.

**1. Catch the init message.** Near the start of the stream, the SDK yields a system message whose subtype is `init`. In Python, import `SystemMessage` from `claude_agent_sdk` and test for it inside the `query()` loop:

```python
import asyncio
from claude_agent_sdk import query, ClaudeAgentOptions, SystemMessage


async def main():
    async for message in query(prompt="Hello Claude", options=ClaudeAgentOptions(max_turns=1)):
        if isinstance(message, SystemMessage) and message.subtype == "init":
            print(message)
            print("Available commands:", message.data["slash_commands"])


asyncio.run(main())
```

**2. Read the `skills` array.** It holds the user-invocable skills that you defined with a `description` or `when_to_use` frontmatter field, together with the bundled skills included with Claude Code. Its contents do not change with the `skills` option on `query()`: a skill shows up whether or not your `skills` list names it. The array therefore tells you what loaded, and it does not tell you what Claude is allowed to invoke.

**3. Read `slash_commands`.** This field lists what you can run by sending `/<name>`: built-in commands, bundled skills, your user-invocable skills and files from `.claude/commands/`. Terminal-only commands such as `/theme` are absent.

**4. Interpret a missing name carefully.** A skill whose frontmatter sets `user-invocable: false` appears in neither the `skills` array nor `slash_commands`. Such a skill has still loaded, and Claude can still use it. Check the frontmatter before concluding that discovery failed.